**Claude for Financial Advisors: what the plugin is**

Claude for Financial Advisors is a plugin from Anthropic, published in the GitHub repository `anthropics/claude-for-financial-advisors`. It gives financial advisors ready-to-run workflows for Claude Cowork. The workflows use live data from the tools an advisory firm already has, reached through third-party connectors, which are links between Claude and outside systems. Advisor skills and connectors come bundled in a single install.

A skill in this plugin is a set of plain instructions written in Markdown and JSON. There are eight:

- `/onboarding`
- `/pre-meeting`
- `/post-meeting`
- `/compliance`
- `/prospect-intake`
- `/portfolio-rebalance-review`
- `/alts-brief`
- `/estate-and-tax-brief`

The plugin holds no client data. When an advisor runs a skill, Claude pulls what that skill needs from the connected third-party systems. Each skill uses whichever connectors are live, and it falls back to paste or upload when a system is not connected.

Writing is treated differently from reading. Any action that writes back to an external system, such as an update to a CRM (customer relationship management) system or a client draft, needs the advisor's explicit approval, and every write to a client system pauses until the advisor gives it.

The repository's README also assigns the roles. Claude gathers, organizes, summarizes, compares and presents information. The advisor exercises judgment, makes the recommendation and gives the advice. The README's own label for the plugin is "Educational and operational support for advisors; not investment, legal, or tax advice."